An engineer at a company that oversees several subordinate Zoom accounts needs text message logs and voice call information from those accounts' contact centers, and asks which permissions reach them.

Zoom calls these sub accounts, and two classic Contact Center OAuth scopes ending in `:master` view their data, according to `classic-scopes.md` in the Zoom plugin for Claude (repository `anthropics/knowledge-work-plugins`). The scope `contact_center_sms:master` views a sub account's SMS log information and is associated with List SMS logs. The scope `contact_center_voice_call:master` views a sub account's voice call information and is associated with List voice call logs. The List SMS logs API appears under a second scope too: `contact_center_sms:read:admin`, described as "View all contact center SMS log information". Because the engineer's goal is sub account data, the two `:master` scopes are the ones whose descriptions match.